**Clearer plugin failures for Claude Code in VS Code**

Plugin trouble became easier to trace in VS Code with the Claude Code release of December 3, 2026. Load errors pointed to where to look, and an unsuccessful attempt to add a marketplace displayed which source had been tried. Under the new look only, an installed plugin reported a failing server and carried a switch plus one menu. These changes came in Claude Code 2.1.336 and belong to the extension's Manage plugins view.